# Prompt review: naming sessions and files in a Claude Code message request

A teammate on Linux drafted this prompt for Claude Code's cross-session messaging, the feature through which Claude sends text from one session to another. The target session is named "release notes".

```text
Tell @release notes that the new entries are in @CHANGELOG.md
```

**Comment 1: quote the name.** The name has a space. Any session name with a space, or with characters outside letters, digits, hyphens and underscores, must be typed in double quotes: `@"release notes"`. A name like `api-worker` needs none. Picking the session from the typeahead would have inserted the quotes.

**Comment 2: check the version.** Messaging starts at v2.1.224 on macOS and Linux (v2.1.234 on native Windows), but session mentions need v2.1.232 or later. There you type `@` and the opening letters of the name, then select the session. The benefit is that Claude Code tells Claude which session is meant, so Claude can message it without listing sessions first.

**Comment 3: typing by hand is allowed.** The picker is optional. If two or more live sessions answer to the name, Claude asks you to choose before sending.

**Comment 4: the file won't be attached for the receiver.** Messages arrive as plain text. If the message Claude sends includes an `@` mention of a file or an MCP resource, the receiving Claude sees the literal mention and Claude Code attaches nothing. That Claude can open the path on its own machine using its own tools, subject to its session's permissions.

Revised:

```text
Tell @"release notes" that the new entries are in CHANGELOG.md
```